**How a chat message reaches a Managed Agents session**

In Claude Managed Agents, as Anthropic's Research Desk workshop teaches it, a conversation is an event log. Saying something to an agent therefore means adding a single `user.message` event to that agent's session. Participants practise this in Act 1, where the chat with the head-of-research agent does not work until the sending code is written. The place to write it is the stub labelled TODO(workshop-1), inside the `sendToHead` function of `src/lib/orchestrator.ts`.